**Q: I'm new to Claude Code and curious how a senior executive actually uses it day to day. Does DoorDash's CTO work in the terminal or an app, and does he still type code himself?**

Andy Fang, DoorDash's co-founder and CTO, described his setup to Boris Cherny in Anthropic's Office Hours interview. For coding he said he usually uses Claude Code in the terminal, and he sometimes experiments with the desktop app. On typing code himself, he said he had set a personal goal of not writing code manually. Instead, he tries to have the agent, Claude Code, "basically write everything." He framed this as a goal he set for himself and something he tries to do.